**Q: Where do I hook up HubSpot in Claude.ai?**

Open Settings > Capabilities, find the HubSpot connector there, and enable it. A connector is the link that gives Claude access to data in an outside tool, in this case your HubSpot CRM. After it is connected, Claude can read your sales data and pull metrics whenever you ask. There is no need to export files from HubSpot or to copy figures into the chat. You could, for instance, write "Pull October through December from HubSpot and show win rate by segment," and Claude would fetch those numbers itself.